A backend lead at a logistics company runs Claude Code, Anthropic's agentic coding tool for the terminal, with its agent teams feature enabled. She also wants to switch on another Claude Code mode without giving up teams, and she needs to know whether the two can be on together.

The mode she wants is Code Mode, and Claude Code 2.1.326 added support for turning it on while agent teams are enabled. For anyone who had already turned Code Mode on, sessions with teams on now start in Code Mode.

She should also expect stricter checks. The same release improved permission checks in Code Mode, so more sandboxed commands now ask for approval or are refused. If Code Mode can't be turned on, 2.1.326 also improved the messages shown, and they now say what the user can do.